An online print seller who takes payments through PayPal asks for a look at a full year of sales, and she wonders why an analysis like that can stall partway through. The content-strategy skill in Anthropic's Small Business plugin names the cause among its gotchas. Calling PayPal's `list_transactions` multiple times in rapid succession, for example by looping through date ranges, may lead PayPal to rate-limit the requests, meaning it temporarily refuses further calls, and return 429 errors. The skill says this matters because without retry logic it fails mid-analysis when it should degrade gracefully. Its bad example is a call to `list_transactions` that hits a 429 error and crashes the skill.